# Questions and Answers: Which Managed Agents Call Does What?

**What are the building blocks?** Claude Managed Agents has four: the agent (model, system prompt, tools, MCP servers, skills), the environment (a container template with packages and network access), the session (a running agent in an environment that performs a task and generates outputs), and events (user turns, tool results, and status updates exchanged with your application). The calls below use the Python SDK.

**Where do Python packages go?** In the environment, a reusable spec whose declared packages are preinstalled in every session.

```python
env = client.beta.environments.create(
    name="cookbook-data-analyst-env",
    config={
        "type": "cloud",
        "networking": {"type": "unrestricted"},
        "packages": {"type": "packages", "pip": ["pandas", "plotly"]},
    },
)
```

Here `unrestricted` exposes the whole internet, and production use calls for a host allowlist.

**Where do the model and instructions go?** In the agent, created with `client.beta.agents.create(name=..., model=..., system=..., tools=[...])` and an optional `metadata` dictionary. The Claude Cookbook data analyst, built on `claude-sonnet-5-5`, gets most of its output quality from the system prompt.

**How does a dataset reach the container?** Upload it through the Files API (beta) with `client.beta.files.upload(file=(filename, f, "text/csv"))`. Then pass the session `resources=[{"type": "file", "file_id": dataset.id, "mount_path": "/mnt/session/uploads/<filename>"}]`, using an absolute container path.

**What starts the work?** A `user.message` event, sent after the session exists, sets the agent going at once.

```python
client.beta.sessions.events.send(
    session.id,
    events=[{"type": "user.message", "content": [{"type": "text", "text": prompt}]}],
)
```